Citing a particular passage of a long specification requires having the whole page, and a search snippet cannot fully capture content of that length. The same limit shows up with lengthy articles and documentation pages. An agent on Claude Platform gets past it by locating the page with one tool and retrieving its complete content with another, after which Claude can point to specific passages. The tools that do this are web search and web fetch, declared together.